Suppose a Claude model declines a request and you want your application code, and not server-side fallback or SDK middleware, to perform the handover. Your code first recognizes that the response is a refusal. It then submits the request to a different model, and the conversation stays with that model afterward. Claude Platform treats this approach as your own retry, and the worked example of it is titled Retrying a refused request on another model.